**Okta org authorization server with a Claude apps gateway**

The Okta org authorization server has an issuer such as `https://example.okta.com`. When `oidc.issuer` of a Claude apps gateway (the gateway Claude Code users sign in to) points at it, the id_token can omit `email` and `groups`, so set `oidc.userinfo_fallback: true`. Groups take two more changes: set `oidc.scopes: [openid, profile, email, offline_access, groups]`, and allow your groups in the Okta app's groups claim filter.